A product manager, Kwame, receives a chart from his engineers showing agent setups as dots around a blue staircase. He has to pick one for next quarter's budget and is unsure how to read it.

The chart follows the Pareto plot in the Claude Cookbook notebook "Cost Optimization on the Claude API" (August 9, 2026). The horizontal axis is cost per 10,000 tasks on a log scale, and the vertical axis is mean pass count across trials. The staircase is the Pareto frontier: the best mean pass rate available at or below a given cost. A dot in the shaded, dominated region costs more than some frontier configuration without scoring higher.

In the notebook's saved insurance-claims run, cached Opus at low effort (about $1,205, 10/10) was dominated by cached Sonnet at medium effort ($494 to $500, 10/10). Kwame should choose the cheapest frontier point that meets his quality bar.